Going from 30 to hundreds of meetings analyzed at once was a goal that one Claude customer tied to longer context windows, which would let the model take in more meeting material together. The point was to make multi-meeting analysis more comprehensive as Claude's capabilities expanded. This forward-looking plan belonged to tl;dv, a meeting intelligence platform, and appears in the Claude case study on the company.